**Q: Making a one-line summary of data handling for Claude's PDF support. Can I just write "ZDR: yes, HIPAA: yes"?**

Both answers are yes, but each needs a qualifier or the summary will mislead. For zero data retention (ZDR), Claude's PDF support is eligible, with restrictions that apply to Covered Models. For HIPAA readiness, PDF support is also eligible, but only when the PDF travels inline through the Messages API, meaning the document is carried in the request itself. A PDF sent through the Files API, where you upload it first and point to it by `file_id`, is not covered by that HIPAA eligibility. A more accurate line reads: "ZDR: eligible, restrictions for Covered Models. HIPAA: eligible for inline PDFs through the Messages API, not the Files API."